**Which parts of this macOS command can I change?**

```bash
sudo mkdir -p /System/Volumes/Data/mnt/memory && sudo chown "$USER" /System/Volumes/Data/mnt/memory
```

It prepares memory stores for a self-hosted Claude Managed Agents worker. Is `$USER` automatically the worker's account, and is the path fixed?

**Answer:** Neither assumption holds. `$USER` is your own username, so the command is right as written only when the worker runs as you. If the worker runs as another user, replace `"$USER"` with that user's name so that it owns the `memory` directory.

The location is one option among others. Should you pick another, change the path in the `/etc/synthetic.conf` line, which tells macOS where the `/mnt` link points, to match. Anthropic has tested only `/System/Volumes/Data/mnt`. Memory stores in self-hosted sandboxes are in beta on the Claude API.